**Troubleshooting: Claude Desktop opens blank, or the Code tab rejects your sign-in**

*Symptom: the app launches to a blank or unresponsive screen.*

1. Restart Claude Desktop.
2. Look for an update, and restart once it is ready. On macOS, choose **Claude > Check for Updates…** in the menu bar. On Windows, press **Alt** and choose **Help > Check for Updates…**, or use the Microsoft Store if the app came from there. On Linux, update with apt.
3. If you are on a managed network, confirm that the firewall allows the CDN hosts listed in the network access requirements.
4. On Windows, open Event Viewer and look under **Windows Logs → Application** for crash logs.

*Symptom: the Code tab, which is Claude Code inside the desktop app, shows `Error 403: Forbidden` or another authentication failure.*

1. Sign out from the app menu and sign back in. This step is the most common fix.
2. Make sure that your paid subscription is active. The qualifying plans are Pro, Max, Ultra, Team, and Enterprise.
3. Try the Claude Code CLI. If it works while Desktop fails, quit the desktop app entirely, reopen it, and sign in again. Closing the window is not enough for this step.
4. Review your internet connection and proxy settings.